Image Generator Megascenes is a connector included in the Image Generator plugin that MegaScenes lists in the Claude plugin marketplace. It connects to megascenes.com. The connector is one of two items shown under "What's included" on the plugin's page, the other being shape-composition-megascenes. The plugin as a whole assembles modular pattern tiles and saves them in the user's MegaScenes library.